**Getting Claude Code to keep going past its first attempt**

When you want Claude Code to iterate on a task and not halt after a single try, put the verification step into the same message as the work. Words such as run, test, compare, or verify do this job. Asking only for a migration leaves out the check, whereas `write the migration, run it against the dev database, and confirm the schema matches` includes one. The Claude Code prompt library calls this pattern "Give it a way to check its own work."